**Two independent lines in `server.conf`**

`server.conf`, SPIRE Server's configuration file, can set a trust domain and an issuer URL whose hostnames differ:

```text
server {
    trust_domain = "prod.example.com"
    jwt_issuer   = "https://oidc-discovery.prod.example.com"
    # ...
}
```

This is valid for Workload Identity Federation with the Claude API. `trust_domain` scopes the `sub` claim of each JWT-SVID, the signed token that carries a workload's SPIFFE ID. `jwt_issuer` gives the issuer URL, the location from which Anthropic fetches signing keys in `discovery` mode. Neither value depends on the other.